**Could someone explain what a "vault" is in Claude Managed Agents? I keep seeing `vault_ids` in examples and I'm not sure what goes inside one.**

A vault is the credential store. It holds credentials that Anthropic manages on your behalf, and you attach it through `vault_ids` when you create a session. The credentials fall into two categories:

- **MCP credentials**, of type `mcp_oauth` or `static_bearer`. They authenticate the agent's connections to MCP (Model Context Protocol) servers and are keyed by `mcp_server_url`.
- **Environment variables**, of type `environment_variable`. They are keyed by `secret_name` and serve clients that authenticate through an environment variable. This type is not yet supported on self-hosted sandboxes.

An agent that talks to an MCP server and also runs a CLI would use one credential from each category.